**Q: Since it's connected to Westlaw, I figure the CoCounsel Legal plugin for Claude is the way to pull a document's full text or get a quick summary of a statute. True?**

That is a mistaken assumption. The CoCounsel Legal plugin in Anthropic's claude-for-legal repository is not meant for retrieving the full text of a specific document. Nor is it meant for summarizing what a particular statute, regulation or treatise says on its own. Its README offers two examples of requests to avoid: "what does the California Evidence Code say about hearsay?" and "what does Wright & Miller say about Rule 11?" A question about how a statute or regulation is being interpreted and applied, by contrast, is one the plugin's Westlaw Deep Research suits.